**Q: If I update our jurisdictions from inside litigation-legal, the other claude-for-legal plugins pick that up too, correct?**

Correct. In Anthropic's claude-for-legal plugins, company name, industry, jurisdictions, practice setting and stage belong to a shared profile rather than to a single plugin. When you change one of them through `/litigation-legal:customize`, the skill tells Claude to write it to the shared file:

```
~/.claude/plugins/config/claude-for-legal/company-profile.md
```

It also has Claude point out the reach of the edit with this note: "This change affects all 12 plugins — any plugin that reads your jurisdiction footprint now sees [new value]."